Why does the Sentry autofix quickstart in anthropics/claude-quickstarts read the Managed Agents event stream with its own loop in `drive()`? The ready-made alternative leaves out three things: stops for `budget_reached`, stops for `retries_exhausted`, and the final message from the agent. A developer who can do without them may drop the hand-written loop for the call below, which also reconnects streams that drop.

```ts
client.beta.sessions.events.toolRunner(sessionId, {tools})
```

The quickstart's CLAUDE.md lists this helper among its optional extensions under the name `SessionToolRunner`.